Who should run the tools? That question splits two engineers building a helper that audits a theater's prop inventory over many steps. One wants to write the call-tool-repeat cycle herself. The other wants Anthropic to keep the state and execute the tools.

Claude Platform has a surface for each preference. A custom agent loop, the cycle the first engineer describes, is built on the Messages API. Claude Managed Agents (beta) fits the second: it provides server-managed stateful agents with Anthropic-hosted tool execution, persistent agent configs, and a sandbox per session.

The deployment platform can settle the matter, since not every platform supports Managed Agents. Where it isn't supported, the alternative is the Messages API with tool use. The `claude-api` skill, bundled with Claude Code, documents both surfaces and says which platforms support Managed Agents.